Passing validation when an agent is saved does not guarantee that its web tool settings will still be accepted later in Claude Managed Agents. On first initializing `web_fetch` or `web_search`, each session validates the configuration anew. A value that no longer holds up at that moment stops the work: the session goes `idle` and does not try again, so waiting will not clear the problem. The signal to watch for is the `session.error` event.